**Testing a few times and tweaking**

The test-and-tweak option for a Claude API prompt consists of trying the prompt a few times and adjusting it to handle a corner case or two, meaning unusual situations that the draft did not handle. It is better than testing only once. It still leaves the application exposed, however, because users often do very unexpected things that the developer has not considered.